Lucía has just fixed the missing dependency that made a plugin's tool server crash, and she doesn't want to wait a quarter of an hour to test it. Claude Code is showing `Skipping connection (recent failure cached; retries automatically in 15 min, or edit the plugin config to retry now)` for that stdio MCP server, because a connection to it failed under 15 minutes ago.

She can force a new attempt right away. In an interactive Claude Code session, she runs `/mcp`, selects the server, and selects **Reconnect**.

Her team also runs an Agent SDK application that loads the plugin. There, the code makes the request, passing the server's name: the call is `reconnectMcpServer()` in TypeScript and `ClaudeSDKClient.reconnect_mcp_server()` in Python. Should the new attempt fail too, Claude Code reports the error from that attempt.